**Self-correction chains and what separate calls allow**

Self-correction is a prompt chain, meaning a task split across sequential Claude API calls, and no chaining pattern is used more often. It runs in three stages: generate a draft → review the draft against criteria → refine it using the review. Because each stage is its own call, the application can log results, evaluate them, or branch to a different path after any stage.